When a 5-minute prompt cache lifetime is too short, the Claude API offers a 1-hour one. In Go, the helper `anthropic.NewCacheControlEphemeralParam()` yields the 5-minute default, so the longer lifetime is requested by writing the struct literal `anthropic.CacheControlEphemeralParam` and filling in its `TTL` field. The Anthropic Go SDK value to put there is `anthropic.CacheControlEphemeralTTLTTL1h`.

```go
System: []anthropic.TextBlockParam{{
    Text:         longSystemPrompt,
    CacheControl: anthropic.CacheControlEphemeralParam{TTL: anthropic.CacheControlEphemeralTTLTTL1h},
}},
```